A Ruby job that walks through thousands of Claude usage rows has no header to set and no page cursor to pass, yet it can still fail partway with HTTP 410. That status means a data refresh has expired the cursor behind the iteration, and the remedy is a new read from page one. The same holds in the other SDK languages. For the beta Usage and Cost Analytics API, the SDKs and `ant` handle the beta header and later pages, with `auto_paging_each` doing the paging in Ruby and `pagingEachItem()` in PHP.